To keep long sessions cheap, the author of a debate-practice tool wrote a filter that deletes quoted evidence from earlier replies before sending the conversation back. The tool also asks Claude to type out each supporting quote in full.

The citations feature of the Claude API handles both concerns. Internally, the model emits citations in a standardized format, and those are then parsed into cited text and document location indices. This makes the feature very efficient with output tokens. The `cited_text` field in each citation is supplied for convenience and is not counted toward output tokens. When a previous reply is passed back in a later turn, `cited_text` is not counted toward input tokens either. The author can enable citations on the evidence documents and drop both workarounds. Enabling the feature does raise input tokens slightly, through system prompt additions and document chunking.